# Thinking types on the Claude API and the models that reject them

A Claude Messages API request selects a thinking mode through the `type` value inside its `thinking` field. Support for each value depends on the model, and an unsupported value produces a 400 `invalid_request_error`.

**Extended thinking** is the mode selected by `"enabled"`. Claude 4.7 and later models don't support it, and they answer:

```text
"thinking.type.enabled" is not supported for this model. Use "thinking.type.adaptive" and "output_config.effort" to control thinking behavior.
```

**Adaptive thinking**, selected by `"adaptive"`, is the replacement on those models. The restriction runs the other way on Claude 4.5 and earlier models, which support only extended thinking. They respond to `"adaptive"` with `adaptive thinking is not supported on this model` and need `thinking: {"type": "enabled", "budget_tokens": N}`.

**Disabled thinking** is refused by every model whose thinking is always on:

```text
"thinking.type.disabled" is not supported for this model. Use "thinking.type.adaptive" and to minimize thinking, set "output_config.effort" to "low".
```

Leaving the `thinking` field out of the request (the C# and Go SDKs name it `Thinking`) gives adaptive thinking on these models. Claude Mythos Preview differs from the rest of this group in one way: no other always-on model accepts extended thinking. It still rejects `"disabled"` and takes the same fix, but its message says that thinking defaults to adaptive mode when not specified, and points to `"thinking.type.enabled"` with `"budget_tokens"`.

**`between_tools`** has the narrowest support, since only Claude Sonnet 5.5 accepts it. On any other model the error begins with `"thinking.type.between_tools" is not supported for this model.` Either drop the field or choose a value that the model accepts.